# Scenario: a usage limit interrupts a Claude Code session

Marco has a claude.ai subscription and is working in Claude Code at his own terminal. Partway through a refactor, a claude.ai usage limit blocks his next request, and a menu appears that he did not ask for.

That menu belongs to `/rate-limit-options`. Claude Code can bring it up without being told when someone hits a limit at their own terminal, and typing the command shows it as well. It presents three ways forward:

- Wait, and have Claude Code continue automatically when the limit resets.
- Add usage credits.
- Upgrade the plan.

Two conditions apply. The command requires a claude.ai subscription, and the wait-and-continue rows require Claude Code v2.1.234 or later. A colleague on an earlier version would need to update to get the waiting choice. Marco's version is recent enough, so he chooses to wait.

That afternoon, with the refactor finished, he tries two lighter commands. The first is `/powerup`, which introduces Claude Code features through quick interactive lessons that include animated demos. The second is `/radio`, which opens the Claude FM lo-fi radio station in the browser. On his laptop a browser opens. On a machine where no browser is available, the same command prints the stream URL instead.

```text
/rate-limit-options
/powerup
/radio
```